A sector head finds a long report text-heavy and asks what other visuals could be added beyond the standard set. The chart index in Task 4 of the initiating-coverage skill, from Anthropic's financial-services repository, offers 10 optional charts. They are customer acquisition trends (chart_19), unit economics evolution (20), product roadmap timeline (21), geographic expansion map (22), R&D investment trends (23), sales and marketing efficiency (24), working capital trends (25), debt maturity schedule (26), ownership structure (27) and analyst price target distribution (35). Adding one to ten of them lifts the total from 25 into the 26–35 range. Each entry in the index is tagged, for example:

```python
"chart_26_debt_maturity_schedule.png - Debt Maturity Schedule [OPTIONAL]",
```